**The worker sandboxes the agent's `bash` tool for me, right? So it's fine wherever I launch it?**

No, and that assumption is risky. In self-hosted Claude Managed Agents, the agent's `bash` tool is a real shell. It has the same permissions and the same network access as the worker process, the program that takes work from your server and runs the agent's shell and file tools.

The worker adds no isolation around that shell. Whatever isolation exists comes from the thing the worker runs in, such as a container, pod or VM. If you launch a worker yourself, put it in a disposable container or VM with nothing inside that you need to protect.